**Do Fable and Mythos models work with the Managed Agents MCP connector? What about the 5.x line generally?**

They do. The MCP connector in Claude Managed Agents (beta) links agents to Model Context Protocol (MCP) servers, and beyond its Claude 4-series models it supports these:

- Fable: `claude-fable-5-2`, `claude-fable-5-1`, `claude-fable-5`
- Mythos: `claude-mythos-5-2`, `claude-mythos-5-1`, `claude-mythos-5`, `claude-mythos-preview`
- Opus: `claude-opus-5-6`, `claude-opus-5-5`, `claude-opus-5`
- Sonnet: `claude-sonnet-5-6`, `claude-sonnet-5-5`, `claude-sonnet-5`
- Haiku: `claude-haiku-5-5`

Pass the chosen ID as `model` when you create the agent, for instance in the Python SDK's `client.beta.agents.create` call that also declares `mcp_servers`.